Yuki runs training for a logistics company and needs a clear way to tell when a colleague has finished practicing the habit-review lesson of "Introduction to Claude Tag," a Claude Academy course. So far she has been asking people whether they read the page, which tells her little.

The lesson defines its own result, in two parts. First, the learner has answered the team-habits checklist, a row-by-row check of what a team already does with Claude, for one channel. Second, the learner has posted the message that gets the first gap started. The checklist builds that message once every row is answered, and it goes to Claude in the channel that was reviewed. Yuki now asks each colleague which channel they checked and whether the message has been posted there.